**Format rules for `amount` in a session budget**

`amount`, inside `max_list_cost`, states how large a Claude Managed Agents session budget (beta) is. Its rules are strict: the value counts US cents, it is a whole number greater than zero, it is written as a string, and it has no leading zeros. So `"50"` means 50 cents, `"125"` means $1.25 and `"500"` means $5. A decimal form like `"25.00"` is rejected. The string type ensures that float rounding is never applied to the figure.

```python
"max_list_cost": {"amount": "500", "currency": "USD"}  # $5
```